After a teammate tidied some configuration files, Sofia noticed that Claude wasn't starting on the pull request that their documentation bot had opened on github.com. She scrolled through it twice and found no explanation.

PR Steward, a Claude Code feature, learns which bots it may work for from the `steward:` block in the repository's `.claude/skills/steward/SKILL.md` file. If PR Steward can't read that block, it doesn't start on the bot's pull request, and the remedy is to fix the block.

The explanation may exist somewhere else. PR Steward's comment about the unreadable block may be on another pull request from a bot, not on the one that Sofia is looking at. She should look through the repository's other bot pull requests for that comment and then repair the block that her teammate changed.